Teams reach Claude through different providers, and seven of those platforms support persistent memory files via the Messages API. Two stand alone: the Claude API and Microsoft Foundry. Three are on AWS: Claude Platform on AWS, Amazon Bedrock and Amazon Bedrock (bedrock-runtime). Two are on Google Cloud: Claude Models on Google Cloud (Google managed) and Claude Models on Google Cloud (Anthropic managed). The feature they share is the memory tool, which lets Claude carry information between conversations.